Creating a Zoom whiteboard and updating its basic information sit at opposite ends of the suffix pattern: creation has no `:admin` scope listed, and the update has nothing but one. The Zoom plugin's reference of granular OAuth scopes, in Anthropic's knowledge-work-plugins repository, lists both forms for the remaining three operations.

| Endpoint | Scopes |
|---|---|
| Create a new whiteboard | `whiteboard:write:whiteboard` |
| Update whiteboard basic information | `whiteboard:update:whiteboard:admin` |
| Get a whiteboard | `whiteboard:read:whiteboard`, `whiteboard:read:whiteboard:admin` |
| Delete a whiteboard | `whiteboard:delete:whiteboard`, `whiteboard:delete:whiteboard:admin` |
| List all whiteboards | `whiteboard:read:list_whiteboards`, `whiteboard:read:list_whiteboards:admin` |